**Claude Code cloud sessions: where they run and who can use them**

A Claude Code cloud session is a Claude Code session that runs on cloud infrastructure managed by Anthropic. The feature was previously called Claude Code on the web, and under that earlier stage it was offered as a research preview. Anthropic announced in the Claude changelog that the preview had ended and that the feature, under the name Claude Code cloud sessions, was generally available. A reader who meets both names is looking at one product: "Claude Code on the web" is the former name and "Claude Code cloud sessions" is the current one.

The location of the work is what shapes how the feature is used. Because the session runs on Anthropic-managed infrastructure, it keeps working when the user's laptop is closed. A developer can hand off a task and step away, and does not have to keep their own computer open until the task finishes.

Access depends on the plan. Cloud sessions are available on the Pro, Max, and Team plans. For Enterprise the condition is the kind of seat a user holds: cloud sessions are available to Enterprise users with premium seats or with Chat + Claude Code seats. An Enterprise user checking for access therefore looks at their seat type as well as their plan.